Twenty-one tools make up the tool list of one analytics plugin in the Claude marketplace. Among them are six whose names begin with compute, five beginning with getTop, three beginning with search and four beginning with recommend, along with getPageGroupsForMapping, list-projects and submitMcpFeedback. The plugin offering this set is Contentsquare, an experience analytics platform for digital businesses.